**Two quarters of feedback and no time to read it**

Priya is the only product manager at a scheduling software startup. Roadmap review is on Monday, and she has survey comments, support tickets, sales call notes and six interview transcripts that nobody has read together. Her usual fix is to skim on Sunday night and present whatever she remembers.

Claude Cowork fits this job. Claude Academy's use case "Feedback synthesis to prioritized themes" describes a workflow of about 10 minutes for product teams. Priya puts her files in one working folder, adds connectors for the tools Claude should use, and runs one prompt. Claude clusters the feedback into themes, counts how often each appears and how severe it is, and attaches a customer quote to each. The output is a one-page Voice of Customer brief, a summary of what customers are saying, written for roadmap review.